`eval-audit-and-sweep` is the Claude Code skill used in Anthropic's "Picking the Right Model" workshop. `SKILL.md` is its entrypoint and routes to the workshop's two phases, audit and sweep. Three reference files back it up: a Phase 1 eval health checklist, a Phase 2 guide to the grid, instrumentation and plotting, and sweep specifics for tau2-bench.

```
.claude/skills/eval-audit-and-sweep/
├── SKILL.md
└── references/
    ├── audit.md
    ├── sweep.md
    └── tau2-bench.md
```